The Claude Code integration for Claude in Chrome was announced as shipped on December 18, 2025, and Anthropic called it the browser extension's most requested feature. It lets users build in the terminal, verify in the browser, and debug with Claude reading console errors and DOM state directly. DOM stands for Document Object Model, the structure of a webpage.